**Can one identity provider token serve both purposes?**

Usually not, when the federation rule in your Linked billing (beta) setup has a blank audience. Such a rule expects `https://api.anthropic.com`, while `auth.claude.com` wants exactly one audience, the app's **Expected audience**, and these values usually differ. Request two JWTs from your identity provider, one per audience. Save the federation JWT where `ANTHROPIC_IDENTITY_TOKEN_FILE` points, since the Anthropic SDK and CLI read it from there, and save the client assertion where `CLIENT_ASSERTION_FILE` points.